Programmatic Tool Calling (PTC) is a capability of the Claude API that lets Claude write code that calls tools. That code runs inside the Code Execution environment. With regular tool calling, every tool invocation requires a round-trip through the model. With PTC the invocations are issued programmatically from the code Claude wrote, so the per-call trip back through the model is no longer required. The Claude Cookbook tutorial on PTC, published November 24, 2025, demonstrates the capability in Python with the model `claude-sonnet-4-6`.